**Q: All five locks are on. Can an app that starts Claude Code still choose which Anthropic organization is pinned at login?**

It can if your managed settings are silent on it. The `allowManaged*Only` locks don't cover `forceLoginOrgUUID`, so Claude Code honors a value from parent settings (those a host app passes at launch) whenever the managed settings it applies contain no org UUID. Once those managed settings include one, it blocks the parent's value and becomes the org UUID that Claude Code enforces. Sign-in through Claude apps gateway doesn't check `forceLoginOrgUUID`. Leave the key out of the gateway's `managed` block, because putting it there makes some signed-in sessions exit at startup.